**Decision guide: where to put a tool-batching nudge for Claude Fable 5.1**

A batching nudge is a one-sentence instruction that asks the model to request all independent tools in one response: "First privately list what you need next; then request every item that doesn't depend on another's result in this one response." Two questions settle whether to use it and how to send it through the Claude API.

*Does the application need it?* When requests spell out the several items to fetch, Claude Fable 5.1 usually calls for them in parallel without help. The nudge is meant for the exception: custom coding agents, bash-and-editor harnesses and computer use, where the task implies the upcoming independent calls and no one asks for them outright. Claude Fable 5.1 might spread those calls over separate turns.

*Can the application use the beta?* The placement depends on the answer.

| Situation | Placement of the nudge |
|---|---|
| Requests send the beta header `mid-conversation-system-clear-at-2026-08-21` | A turn-scoped system message following the user message with the tool results |
| Requests do not use that beta | A text block inside the same user message, after the `tool_result` blocks |

A turn-scoped system message is a `messages` entry with `role: "system"` and `clear_at: "next_user_message"`. The feature is in beta, which is why it requires the header. With `BATCH_NUDGE` holding the sentence above, the Python entry looks like this, and a new one is added each time results are returned:

```python
{"role": "system", "content": BATCH_NUDGE, "clear_at": "next_user_message"}
```

On the path without the beta, order inside the user message matters: the tool results come first and the text block with the sentence follows them.